**Current limits of generative AI**

Generative AI, including large language models like Claude, has limits that currently include four areas. Knowledge cutoffs mean that the model's information might be outdated. Hallucinations are confident inventions, such as a source that sounds plausible but isn't real. Context window size caps how much content the model can work with at once. Complex multi-step reasoning is the fourth area in which today's systems can fall short.